**Q: Claude Code registers the official plugin marketplace by itself. I'd like to try turning that off on some machines and switch it back later. Any catch?**

There is one. Setting the environment variable `CLAUDE_CODE_DISABLE_OFFICIAL_MARKETPLACE_AUTOINSTALL=1`, delivered through the `env` block in managed settings, stops interactive terminal sessions from auto-registering the official marketplace. A machine that started once with it set doesn't resume auto-registration after you unset it, so the trial doesn't reverse itself.

The variable also doesn't remove a marketplace that's already registered. You may not need it at all: the `strictKnownMarketplaces` allowlist and the `blockedMarketplaces` blocklist gate the same auto-registration without it.